An org-wide installation of the Claude app on Slack Enterprise Grid changes what a workspace-level uninstall does in Claude Tag. If the Grid is connected to Claude and the org-wide installation also includes a workspace, uninstalling that workspace's own Claude app leaves Claude working there, and the data might not be deleted. To have the data deleted, ask a Slack Org Owner or Org Admin to remove the workspace from the org-wide installation before you uninstall. To keep the data, leave the workspace's own installation in place.